When a project's thread finishes, or a user's reminder on a thread falls due, the project chat in Claude Desktop on third-party (3P) resumes work by itself. Whether Claude checks with the user before launching a further thread depends on the chat's permission mode: the safety classifier makes the call in **Auto**, and in version 20.12914.0 or later **Manual** and **Accept edits** skip the question unless `autoModeEnabled` is `false`. Threads keep prompting as their individual modes require. These app-initiated turns are called automatic turns.